A marketing director at an accounting-software firm is drafting next year's team calendar. Last year the team studied rivals once, in January, and was surprised by a launch in the spring. She asks how often the work should recur.

The `competitive-brief` skill in the Marketing plugin of Anthropic's `knowledge-work-plugins` repository recommends a research cadence with three levels. Deep competitive analysis happens quarterly and means full research across all sources. Competitive monitoring happens monthly and is a scan for new announcements, content and messaging changes. Real-time alerts are ongoing and are set up for competitor brand mentions, press and job postings. On her calendar, that means four full studies, twelve monthly scans, and a set of alerts that run throughout the year.